A scheduled task that once went ahead may be found waiting for its user after an update to Claude Code 2.1.325. One cause applies to Desktop, IDE and SDK hosts, where that release narrowed when a rule is offered by itself: only if saving it would let that command be allowed again. Tasks that relied on one of these rules are the ones affected. The option that changed is "Always allow".